A scheduling product for dental offices has two codebases: a Python back-office job and a TypeScript signup service. Both onboard new offices, and both should register the office as a distinct customer of the product's Claude API usage. A developer porting the Python line to TypeScript wonders whether the method is spelled the same.

The record being created is a user profile, which attributes requests to one end customer. The accessor follows each language's casing. The Python SDK uses `client.user_profiles.create(...)`, and the TypeScript SDK uses `client.userProfiles.create(...)`.

```python
profile = client.user_profiles.create(  # TypeScript: client.userProfiles.create
    name="Example Corp",
    external_user_details={"reference_id": "cust-123"},
)
```

The call isn't idempotent, so whichever service creates the profile saves the returned `uprof_` ID on the office's customer record, and the other reuses it. On the Claude API it takes a Developer API key or a `workspace:developer` token, not an Admin API key.